**We lost the Inference hooks signing secret. Can Anthropic show it again, or do we make a new one, and what breaks if we do?**

Make a new one; a secret is revealed only once. On the Claude Enterprise Inference hooks settings page, the button under **Request signing** reads **Rotate secret** when a secret exists and **Generate secret** when the organization has none yet.

Rotation cuts over immediately. The old secret can no longer be retrieved, and no request is ever signed with both, so don't count on an overlap period. Even so, requests signed with the previous secret can briefly keep reaching your AI security server, whose signature verification has to handle that switchover. Rotating while the circuit breaker is tripped also ends automatic recovery.